Rolling a Plugin back, moving members forward to a stored version that was not being served, and pinning the current version as it is are all done with one request in the Plugins API for Claude Enterprise organizations. The direction comes from the version chosen: earlier than the served one, later than it, or the same. Whichever is picked, the organization-owned Plugin ends up pinned, a state that currently has no undo. The choice is passed as `served_version_id` to Update Plugin, `POST /v1/organizations/plugins/{plugin_id}`.